Canceling a Claude Max, Ultra, or Team plan, downgrading it to an ineligible plan such as Free or Pro, or getting it refunded all have the same effect on the plan's included monthly API credits. New credits stop when the plan ends. Credits that the linked Claude Console organization already has stay usable until they expire.